**Troubleshooting: low breadth numbers in Claude Enterprise analytics**

Breadth signals measure how many members use Claude and whether usage is taking hold. Treat a low reading as a diagnostic rather than a proof. It tells you where to look, not what you will find, and one dashboard shape usually has more than one possible cause.

*Before you start:* get a group-by-group view, because a high count can be a single enthusiastic team. Use the Analytics API by group, or join the spend CSV to your group mapping.

**Symptom: active members are low in one group.**
Active members, by group, shows whether adoption is spread across your groups or concentrated in one. Check access and awareness. Does the group have Claude, and has it been properly enabled? A low count can simply be a team that never was.

If the members don't know Claude exists or haven't been trained to use it, the fix is usually enablement rather than a settings change. Replay the company workshop or run a targeted session for the group.

**Symptom: few members return week over week.**
This signal separates members who come back from members who try Claude once and stop. Check onboarding and expectations, beginning with what the first session promised.

**Caution: identical counts can have opposite meanings.**
A flat count in a group that never had its enablement session points to missing awareness or training. The same count in a team that once had access and stopped coming back calls for the opposite interpretation. Find out which history applies, for example by asking the group's lead, before you choose a fix.